**Shared project settings versus user settings in Claude Code**

Shared project settings, stored in `.claude/settings.json`, rank above user settings in `~/.claude/settings.json`. Take `spinnerTipsEnabled`, the key for the tips under Claude Code's spinner. You set it to `false` in your user file, and your team commits this to the project file:

```json
{
  "spinnerTipsEnabled": true
}
```

Claude Code uses the project value, so you see tips in that project and nowhere else.